**Q: Claude Code just died with `tools.14.custom.input_schema: JSON schema is invalid`. I searched my setup for a tool called "14" and found nothing. What is it pointing at?**

The number is a position, not a name. When Claude Code calls the Claude API, the request carries a list of tools, and each tool declares an `input_schema` that describes its parameters. The full error has this form:

```text
API Error: 400 ... tools.N.custom.input_schema: JSON schema is invalid
```

`N` marks where the failing tool sits in that request's tool list, so you can't look it up by name. The message means the tool's `input_schema` isn't valid JSON Schema draft 2020-12. The API validates the schema and rejects the entire request when one tool fails.